`%localAppData%\Microsoft\Windows\WER` is the usual location of per-user reports from Windows Error Reporting (WER), the Windows feature that keeps a report for each crash or hang. It is one of two places to check when an Office app fails during a Claude for M365 session. The path comes from an archived Microsoft Learn blog post, "Windows Error Reporting (WER) for developers", which says that reports are "usually" saved there. For the signed-in user, open this subfolder:

```text
%LOCALAPPDATA%\Microsoft\Windows\WER\ReportArchive
```